An architecture firm's planning agent hands parts of a job to helper agents. After a helper stops, its requests linger in the developer's pending list, because no result for them ever shows up.

In Claude Managed Agents, when the server closes a subagent's tool call, the session stream may reveal nothing beyond the status of that subagent's thread. A Python client should treat two thread events as the signal to discard calls:

```python
case "session.thread_status_idle":
    if event.stop_reason.type != "requires_action":
        drop_thread(event.session_thread_id)
case "session.thread_status_terminated":
    drop_thread(event.session_thread_id)
```

```python
def drop_thread(thread_id: str) -> None:
    for call in list(calls.values()):
        if call.session_thread_id == thread_id:
            del calls[call.id]
```

`calls` holds pending tool-use events by ID. A terminated thread always loses its calls. An idle thread loses them unless its `stop_reason.type` is `requires_action`, in which case they stay.